Four skills cover general workspace reading and updating (actvox), saved documents (actvox-document), interactive HTML blocks (actvox-html-page) and workspace setup (actvox-team-setup). Three slash commands list waiting items (/actvox-inbox), propose a workspace structure (/actvox-setup) and check the connection (/actvox-status). One further component, actvox-worker, handles a single assignment or @mention. All of these are included in the ActVox plugin in the Claude marketplace.